Having AI trained on the brand's voice, along with automated brand compliance, puts a retailer at 5-6 on a six-point measure of AI readiness. A company that has guidelines but reviews content manually scores 3-4, and one that lacks style guides and speaks in an inconsistent voice scores 1-2. This measure is the brand and content governance dimension, one of eight in the readiness matrix of Anthropic's Enterprise AI Transformation Guide for Retail.